# Worked example: one developer's Claude Code activity for September

An engineering manager at a company on a Claude Enterprise plan wants a monthly summary of one developer's Claude Code use. List User Activity (`GET /v1/organizations/analytics/users`, a beta Claude API endpoint that needs a key with the `read:analytics` scope) provides it. Sending `starting_date` selects date-range mode, which returns one row aggregated over the range, and `ending_date` is exclusive.

```bash
curl -g -G https://api.anthropic.com/v1/organizations/analytics/users \
    -H 'anthropic-version: 2026-10-21' \
    -H "Authorization: Bearer $ANTHROPIC_API_KEY" \
    --data-urlencode 'starting_date=2026-09-01' \
    --data-urlencode 'ending_date=2026-10-01' \
    --data-urlencode "filter[]=user_id:$USER_ID"
```

`USER_ID` holds the developer's tagged `user_...` identifier. The manager reads `claude_code_metrics.core_metrics`, which has five members: `commit_count` for commits made via Claude Code, `pull_request_count` for pull requests created via Claude Code, `lines_of_code` with `added_count` and `removed_count`, `distinct_session_count`, and `artifacts_created_count`.

Two of these deserve a closer look over a range. The session figure, a number or null, adds up each day's distinct sessions. A session essentially never spans a UTC day, so the monthly total is in practice the true distinct count. The artifact figure is exact: an artifact counts once, on the day a session first saves it, so no two days share a creation. September is fully covered, because counting began on 2026-08-17. Days before that date show 0.

To see how the developer responded to proposed file changes, the manager turns to `claude_code_metrics.tool_actions`. It lists the file modification tools `edit_tool`, `multi_edit_tool`, `notebook_edit_tool` and `write_tool`, and each one has an `accepted_count` and a `rejected_count` of tool proposals.